A Claude project created from your working folder suits a forecast that you redo every month. The working folder is the local folder, shared with Claude in the Claude desktop app, that holds files such as the driver model and the prior assumptions memo. Turning it into a project keeps the model, Claude's memory and any scheduled runs attached.